`ant --debug beta:agents list` is the documented example of debugging with `ant`, the Claude API's command-line tool. Read from left to right, it names the program, then the global flag, then the resource, then the action:

```bash
ant --debug beta:agents list
```

`--debug` directly follows `ant`. After it comes `beta:agents`, the agents resource under the prefix used for beta resources, and last comes `list`. The flag prints the HTTP request and response to stderr with API keys redacted.